**Which endpoint does the Files API's "not eligible" status refer to?**

*I've been on the Claude API for a while and track data handling per endpoint. I know the Files API is marked not eligible for a couple of things. Which path should I attach that to, and what exactly are the two items?*

Attach it to `/v1/files`, the applicable endpoint for the data handling status of the Files API, Claude Platform's feature for uploading files and referencing them by `file_id`. The status has two parts. The first is zero data retention (ZDR), for which the Files API is not eligible; files remain until explicitly deleted or until their configured expiration arrives. The second is HIPAA, for which it is also not eligible.